**Do published scores replace my own evals?**

*Claude Opus 5.6 shows 99.2% for French and 99.0% for Japanese on Global-MMLU. Can't I cite those and skip building tests for those locales?*

Those numbers answer a different question. Each is a zero-shot benchmark score expressed as a percentage of Claude Opus 5.6's own English score, measured with adaptive thinking at `max` effort. They describe the benchmark, and your application's output still needs measuring.

For an application built on Claude that supports several languages, define success criteria, build evaluations, and measure output quality in each language you support. General evaluation methods apply to this work. In your case that means results for French and results for Japanese, plus any language you add later, including ones outside the benchmark.